**Before rewriting anything else in a seed catalogue bot**

Gardeners ask a seed company's bot, running on `claude-opus-5-5`, when to sow. The bot has a planting-calendar function explained as "Gets dates." and it is used at odd moments. The team is debating a larger rebuild.

The cheaper first step is the tool's `description` field in the Claude API `tools` parameter. An extremely detailed description is by far the most important factor in tool performance, because more context helps Claude determine when and how to use a tool. The target is at least 3–4 sentences for each tool, and more if the tool is complex.

```json
"description": "Returns the recommended sowing window for one vegetable in one growing zone. Use it when a customer asks when to plant. Do not use it for flowers or order questions. It returns dates only, with no care advice."
```

That replacement is four sentences long, which suits a simple lookup like this one.